**Briefing: nested attributes without fields in `anthropic_beta_agents`**

*Subject.* The `anthropic_beta_agents` data source belongs to the Anthropic Terraform provider, published as `anthropics/anthropic` and in public beta. It returns agents under the read-only list `items`. Some settings in its schema end in named nested attributes that list no fields of their own. Two cases are covered here, along with a neighbouring attribute that does carry fields.

*Inline agents in workflows.* Inline agents are agents that are not saved. Whether the plan of a workflow run can define them is given by `items.multiagent.multiagent_20261001.workflows.enabled.inline_agents`. This read-only attribute is not a Boolean: it contains the nested attributes `disabled` and `enabled`, and the schema shows no fields beneath either of them.

*Tool permission policies.* The same shape appears under `items.tools.agent_toolset_20260401.configs`, with three names in place of two. The `bash` tool config has a `permission_policy`, the permission policy for tool execution, made up of `always_allow`, `always_ask` and `auto`. The `permission_policy` of the `edit` tool config has those three as well. All are read-only, and all are documented without fields.

*The contrasting case.* Next to `inline_agents`, under the same `workflows.enabled` parent, is `predefined_agents`, an Attributes List of the saved agents that a run's plan can use. Each one is resolved to a specific version, and each entry has two read-only fields: a String named `id` and a Number named `version`.